A ferry operator's developer considered adding random-skip logic to a young screening server so that it would handle only a tenth of staff traffic. Inference hooks, the Claude Enterprise feature that gets verdicts from an organization's AI security server, already samples on Anthropic's side.

Under **Rollout**, **Requests inspected (%)** accepts 0 to 100. A value of 100 inspects everything, 0 turns inspection off, and 10 gives the developer the intended share while the server is brought up. Each request rolls once for its whole conversation turn, so one conversation may have some turns inspected and others not.

Sampling overrides the failure policy for traffic it skips. Requests and files outside the percentage proceed uninspected even when failure handling is **Block the request**, so full coverage requires raising the value to 100.